**`Stop` hook for a typecheck in Claude Code**

A `Stop` hook runs your command whenever Claude tries to end its turn in Claude Code. This version, placed in `.claude/settings.json`, enforces a TypeScript typecheck:

```json
{
  "hooks": {
    "Stop": [
      {
        "hooks": [
          { "type": "command", "command": "pnpm tsc --noEmit 1>&2 || exit 2" }
        ]
      }
    ]
  }
}
```

Exit code 2 is what blocks the stop. Claude receives whatever the command prints to stderr as the reason it can't finish yet, so `1>&2` redirects the compiler output there. One limit applies: after eight consecutive blocked stops with no tool call between them, Claude Code overrides the next block.